An agency writes email newsletters for a dozen clients and wants a dashboard showing how much text Claude generated for each one. The drafts are streamed from a Rust service, and the developer can't see where the figure would come from among the passing fragments.

With the Claude API Rust SDK, token usage is read from the accumulated message, the complete response that a stream builds when `accumulate()` is called before `.await`. Await `final_message()` and look at its `usage`:

```rust
let mut stream = client.messages().create_stream(params).accumulate().await?;
while let Some(event) = stream.try_next().await? {
    if let Some(text) = event.text_delta() {
        print!("{text}");
    }
}
let message = stream.final_message().await?;
println!("\n{} output tokens", message.usage.output_tokens);
```

`message.usage.output_tokens` is the number to record for each client's draft. The `\n` at the start of the format string moves the count onto a line below the streamed text.